A request like "Analyze sales data and create a presentation" spans two kinds of document, and one Claude Messages API call can cover both. The developer lists the Agent Skills in the `container` parameter, for instance the Anthropic `xlsx` and `pptx` Skills, and Claude brings in the ones relevant to the request on its own. Relevance-driven loading is known as automatic use, while multiple Skills combining for a complex workflow is called composition.